Four things need to be established about a weighted ranking of options once its weights are shifted: whether a different option comes out on top, the weighting at which that switch happens, the criterion that the decision really depends on, and whether any option fails to win at every plausible weighting. These four checks make up the sensitivity analysis that the Claude for Manufacturing plugin's trade-study-report skill prescribes for a trade study.